**TypeError when passing my httpx client to Anthropic()**

*The Anthropic Python SDK runs on `httpx`, right? I built a client from the `httpx` package, handed it over as `http_client`, and got a `TypeError`.*

The library underneath is `httpx2`, an API-compatible fork of `httpx`, and the two are separate packages. The SDK sends its requests through `httpx2`, so the `http_client` argument has to be an `httpx2` client. A client from the `httpx` package is rejected with exactly the `TypeError` you hit.

You picked the right argument, though: `http_client` is where you customize HTTP behavior, proxies and transports included. Swap in the SDK's `DefaultHttpxClient`:

```python
from anthropic import Anthropic, DefaultHttpxClient

client = Anthropic(
    http_client=DefaultHttpxClient(
        proxy="http://my.test.proxy.example.com",
    ),
)
```